A missing-scope 403 that costs no quota is unusual in the Compliance API, where a valid key without the required scope normally spends one unit. One endpoint verifies scope ahead of its rate limit and so charges nothing for that error. The same endpoint can charge a 404 twice, once to the shared limit and once to its own limit. This happens when the feature is unavailable to the requested organization, when its page has been turned off there, or when the organization is not one the endpoint serves. The endpoint is Security posture.